The engineering director at a logistics company has a finance partner asking two questions: how much are developers using their AI coding tool, and what is the company getting back for the money? She also wants to cap spending and to give different people different levels of access.

On Anthropic's Claude Code product page, those features appear under the Claude Enterprise plan. Enterprise includes everything in the Team plan, which provides Claude Code for every seat, and adds five items:

- Claude Security
- usage and ROI (return on investment) analytics
- role-based access
- spend limits
- custom data controls

Usage and ROI analytics address the finance questions, spend limits address the cap, and role-based access addresses who gets which level. Usage limits apply, and prices and plans are subject to change at Anthropic's discretion.